**Delivering finished work after Claude has paused**

A build has finished, and Claude's last response on the Messages API was a call to the wait tool of async tools. A single `user` message, the next one, resumes the conversation with two blocks: one closes the wait, and the other carries the build's late result. The block for `wait` is always an ordinary `tool_result`, never one with `status: "running"`.

```json
[
  { "type": "tool_result", "tool_use_id": "toolu_04", "content": "A result arrived." },
  { "type": "tool_result", "tool_use_id": "toolu_03", "content": "The build succeeded." }
]
```